`no OpenShell gateway answered` is the message that `start.sh` prints in the `openshell/` self-hosted sandbox demo of anthropics/claude-quickstarts, which runs each managed-agent session in an NVIDIA OpenShell sandbox. It means that `openshell sandbox list` failed, and `openshell status` shows why. If the status reads `No gateway configured.`, the CLI has no gateway registered, and this command adds one:

```
openshell gateway add https://127.0.0.1:17670 --local --name openshell
```

A gateway that is registered but does not answer needs a restart, followed by a read of its log:

```
systemctl --user restart openshell-gateway
brew services restart openshell   # macOS
```